A veterinary clinic's assistant orders blood panels and keeps chatting while the analyzer works. Often the vet types a follow-up, or attaches an X-ray, at the moment the panel is ready. The developer has been holding those inputs back for an extra turn, believing they can't travel with the panel.

They can. On the Claude Messages API, the panel is an async tool's late result, a `tool_result` sent after the call's first result with `status: "running"`. A `user` message may hold both the late result and text or an image, provided the `tool_result` blocks lead:

```text
user:
  tool_result (late, status "completed")
  text (vet's follow-up)
  image (X-ray)
```

The reverse order returns the 400 `` `tool_result` blocks must come before other content ``. So does content in a `user` message placed right before this one, because consecutive `user` messages are merged.